**Q: I'm mocking the Anthropic Admin API's single-key lookup for tests. What do realistic values look like for the status, name and date fields? I'd guessed the dates were Unix integers.**

The dates are strings in the example response for the Admin API's Retrieve API Key endpoint (`GET /v1/organizations/api_keys/{api_key_id}`, which requires an Admin API key). These are the relevant fields, with the rest omitted:

```json
{
  "created_at": "2024-10-30T23:58:27.427722Z",
  "expires_at": "2024-10-30T23:58:27.427722Z",
  "key_type": "user",
  "name": "Developer Key",
  "status": "active"
}
```

Both `created_at` and `expires_at` are timestamps written as `2024-10-30T23:58:27.427722Z`, with a date, a time carrying six fractional digits, and a trailing `Z`. The sample key is named `"Developer Key"`, its `status` is `"active"`, and its `key_type` is `"user"`. Treat these as one example's values rather than a complete list of what each field can hold.